# Plan approval and turn timing in Claude Code

Two Boolean settings change what Claude Code shows at the end of a piece of work. Both can go in any settings file: user (`~/.claude/settings.json`), project (`.claude/settings.json`), local (`.claude/settings.local.json`), or the managed settings an organization deploys.

## After a plan

When Claude finishes a plan in plan mode, Claude Code presents an approval menu. Planning can consume a large share of the conversation context. The key `showClearContextOnPlanAccept` addresses this by placing a new option at the top of the menu, **Yes, clear context and …**. Choosing it approves the plan, clears the conversation context, and begins implementation from the plan alone.

The ellipsis stands for the rest of the label, which carries two pieces of information: the permission mode the session continues in, and how much of the context the planning used. The key defaults to `false`, and in that state the menu has no clear-context option.

## After a response

Each response is followed by a turn duration message such as "Cooked for 1m 6s · done 6:05 PM". The clock after "done" is the time the turn finished. Its format comes from the `timeFormat` setting and its zone from `timeZone`.

The key `showTurnDuration` decides whether the message appears. It defaults to `true` and is listed in `/config` as **Show turn duration**. If no settings file sets it, a value that an older version left in `~/.claude.json` applies.

This file adds the menu option and hides the duration message:

```json
{
  "showClearContextOnPlanAccept": true,
  "showTurnDuration": false
}
```